A technical writer's agent hands parts of a large documentation job to helper agents. The tool log shows every call in one stream, and she cannot tell which helper made which edit.

In the Python Agent SDK (`claude-agent-sdk`), these helpers are subagents, and tool hooks (callbacks that run around tool calls) identify them. `PreToolUseHookInput`, `PostToolUseHookInput` and `PostToolUseFailureHookInput` each have two optional string fields: `agent_id`, the subagent identifier, and `agent_type`, the subagent type. They are present when the hook fires inside a subagent. Because they are optional, she reads them with `.get()`:

```python
def label_call(hook_input):
    agent = hook_input.get("agent_id")
    if agent is None:
        return hook_input["tool_name"]
    return f'{hook_input.get("agent_type")}/{agent}: {hook_input["tool_name"]}'
```

The helper works before a call, after a success and after a failure.